A community theater has a props agent, a stage-manager agent whose definition lists it, and a nightly job that runs the stage manager to draft tomorrow's call sheet. The developer upgraded the props agent's model and pointed the stage manager at the result, yet the nightly job still reaches the old props agent.

One hop remains. In Claude Managed Agents (beta), changing an agent's list to reference another agent's new version is itself an update, so the stage manager received a new version too. The nightly job is a scheduled deployment, and it keeps the old stage-manager version until someone moves it.

Work outward from the first change. After each agent update, move its version pins, its scheduled deployments and any agents that list it to the new version. Repeat the process for every agent updated along the way.